# Reading the Work Queue of an Environment in the Claude API

An environment in the Claude API has a work queue. Work items wait in it, and workers poll it to pick them up. The Get Queue Statistics endpoint, `GET /v1/environments/{environment_id}/work/stats`, summarizes that queue for one environment. The endpoint is in beta, and Anthropic's example requests carry the header `anthropic-beta: managed-agents-2026-04-01`.

A successful call answers with a `BetaSelfHostedWorkQueueStats` object that has five fields: `type`, `depth`, `oldest_queued_at`, `pending` and `workers_polling`. The `type` field identifies the kind of object and holds the value `"work_queue_stats"`.

## Two counts for two stages

The fields `depth` and `pending` both count work items, but at different points in their handling.

- `depth` counts the items that are still waiting to be picked up.
- `pending` counts the items being processed, which here means that they have been polled but not acknowledged. Its default value is 0.

A reading of `depth: 12` and `pending: 3` therefore describes twelve items waiting for a worker and three items that have been polled and have no acknowledgment yet.

## One timestamp that spans both stages

The field `oldest_queued_at` does not separate the two groups. It is an RFC 3339 timestamp for the oldest item in the work stream, and queued items and pending items are both included. The timestamp can therefore belong to an item that a worker has already polled. A response can show `depth: 0` together with a non-null `oldest_queued_at` when pending items remain. The field is null if the stream is empty, so code that parses the timestamp needs a branch for null.